The `/review-contract` skill in Anthropic's Legal Productivity Plugin closes its notes with a standing instruction to Claude: "Always remind the user that this analysis should be reviewed by qualified legal counsel before being relied upon for legal decisions". The reminder has no condition attached, so it applies to every contract review. It fits the skill's statement that it assists with legal workflows but does not provide legal advice.